A developer is watching an agent work through a long database migration and has to leave for a meeting. He hesitates over Ctrl+C, fearing that it will kill the run and lose the progress.

He is attached with `ant beta:sessions connect`, the `ant` CLI command that joins a terminal to an existing Managed Agents session. In that view Ctrl+C only detaches, and Ctrl+D on empty input does the same. The session keeps running after either key.

When the meeting ends, he runs the command again with the same session ID:

```sh
ant beta:sessions connect <session-id>
```

Reconnecting reloads the full history, so the work done during his absence appears in the transcript, and live following continues from there. Halting the agent's work takes a different key: Esc interrupts the running agent by sending a `user.interrupt` event.